The tunnel token and TLS private keys are what need protecting at rest after a Helm install of MCP tunnels with programmatic access. MCP tunnels on Claude Platform are in research preview. With Anthropic's chart version 2.1.0, the setup component writes that material to the `mcp-tunnel` Secret, so its namespace calls for the organization's usual Kubernetes Secret safeguards. Helm's release-history Secrets store the Workload Identity Federation settings, which is harmless because those settings merely identify things. They are the `api.wif.*` values.